**Change ticket: monitoring and network updates through the Claude Admin API**

**Summary.** Replace the IP allowlist, turn on the Compliance API, and move telemetry to a new OpenTelemetry destination in our Claude Console organization.

**Planned requests** (each path follows `https://api.anthropic.com/v1/organizations`):

```
POST   /ip_allowlist
POST   /compliance_settings
POST   /telemetry_destinations
POST   /telemetry_destinations/{destination_id}/workspaces/{workspace_id}
POST   /telemetry_destinations/{destination_id}/test
DELETE /telemetry_destinations/{destination_id}/workspaces/{workspace_id}
DELETE /telemetry_destinations/{destination_id}
```

The first line replaces the allowlist, and the second switches the Compliance API on or off. The next three add the new destination, put a workspace on it and test it. The last two take the workspace off the old destination and delete it. If the new destination needs an edit, `POST /telemetry_destinations/{destination_id}` changes it.

**Credential.** All of these affect how the organization is protected or monitored, so the Admin API classes them as sensitive actions, which by default call for an access token with the `org:admin` scope. The test request is in that class too.

**Environment step.** The operator's shell normally has an API key exported. When an access token and `ANTHROPIC_API_KEY` are both set, the SDK and the `ant` CLI send the key, so clear it before starting:

```bash
unset ANTHROPIC_API_KEY
```

**If a request fails.** Read `error.details.error_code` in the response. A 403 with `api_key_sensitive_actions_disabled` says that an API key went out; repeat the environment step and resend with the access token. The other code for sensitive actions, `cannot_remove_last_rbac_role`, arrives with a 400 when a request would leave the organization with no admin. Nothing in this ticket removes or demotes a member, so it is not expected here.